**Questions and answers: workspace and channel IDs in the Claude Tag API**

*Who can use this API?*
Only Claude Enterprise organizations. It is a beta, identified by the header `experimental-claude-tag-2026-10-21`.

*Why does a channel that I can see in Slack have no Claude Tag API ID?*
IDs exist only for channels and workspaces that are set up, which means that Claude Tag has a settings record for them. Until then the channel stays out of the API's lists. If you need every channel in a workspace, ask Slack.

*When does a workspace get its record?*
Normally at the point when an organization owner connects it. For an Enterprise Grid, the connection is followed shortly by the setup of up to 200 workspaces.

*Which ID do I pass to Get Slack Workspace?*
The `slws_` ID that a lookup gives you, not Slack's workspace ID. In the Python SDK:

```python
client = anthropic.Anthropic()

workspace = client.beta.organization.claude_tag.slack_workspaces.retrieve(
    "slws_011CZkZnWa7xPc3uJfZe5LgT"
)

print(workspace.settings.instructions)
```

*Where do Slack's own IDs appear in a response?*
In the `slack` field. For an object whose `type` is `slack_workspace`, it holds `workspace_id` only. For `type` `slack_channel`, it holds both `workspace_id` and `channel_id`.

*Can a `404` tell me that a channel belongs to another organization?*
No. Unowned and nonexistent channels and workspaces return the same `404`. Your organization owns a workspace and its channels while the connection that an owner made in claude.ai remains active.